A gym chain has a modest agent that drafts the weekly class-schedule notice from one spreadsheet. The developer copied its config from a larger project that uses the `multiagent_20261001` type in Claude Managed Agents (beta), and stripped out every setting that looked unnecessary.

Removing a setting didn't remove the feature. On this type, an agent created without `workflows` has dynamic workflows enabled by default. These let an agent start a workflow run, which suits work with many pieces, such as hundreds of documents. A single spreadsheet and a short notice don't call for that, and every agent in a run uses tokens.

Dynamic workflows should be left off for simple agents. Because the default is on, leaving them off means saying so:

```
workflows: {"type": "disabled"}
```

Later updates that omit `workflows` keep it off, while sending `workflows: null` enables it again.